**Gateway startup with a removed `desktop` setting**

A `desktop` setting in the gateway can be one that Claude Desktop has removed. Before Claude Code 2.1.341, the gateway did not start in that case. The release of December 9, 2026 changed this, so the gateway started anyway and gave a warning instead.